**I'm new here. I tried signing in to my company's org from Claude Code in the terminal and got a message about the Enterprise Admin Console, and the login didn't stick. Did I break something?**

Nothing is broken on your side. This message appears while your organization's **Allow sign-in from Claude Code in terminals and IDEs** switch is off:

```text
You chose an organization that is managed in Anthropic's Enterprise Admin Console
```

In that state, Claude Code doesn't save the sign-in. The switch is off by default, so an administrator has to turn it on in the Enterprise Admin Console. It doesn't affect Claude Desktop, so the Desktop app tells you nothing about whether the switch is on.